**Q: `ttlMs` in an MCP discovery response: what is it, and what unit?**

Milliseconds. In Model Context Protocol (MCP) version 2026-07-28, `ttlMs` is a required number on the `DiscoverResult` returned for `server/discover`. The server uses it to hint at how long the client MAY keep the response cached before fetching it again. If you know HTTP caching, the semantics parallel the max-age directive of `Cache-Control`. The specification's example sets it this way:

```json
"ttlMs": 3600000
```

That value works out to one hour. The field is a hint and caching is worded as MAY, so a client is permitted to cache for that period without being obliged to.